# Briefing: Fair Use and Safe Harbor in a Copyright Triage

**Subject:** two points the copyright mode of the `infringement-triage` skill examines. The skill belongs to the ip-legal plugin in `anthropics/claude-for-legal`, and its output is a triage for attorney review, not a finding of infringement or non-infringement.

**Fair use.** 17 U.S.C. § 107 sets four factors, and they are analyzed as a whole:

1. Purpose and character of the use, including transformativeness and whether the use is commercial or non-commercial.
2. Nature of the copyrighted work, factual or functional as opposed to creative.
3. Amount and substantiality of the portion used.
4. Effect on the market for the original.

**Cases to have in view.** The skill names two recent touchstones: *Google LLC v. Oracle America, Inc.*, 593 U.S. 1 (2021), and *Andy Warhol Found. for the Visual Arts, Inc. v. Goldsmith*, 598 U.S. 508 (2023). It tells Claude to handle transformativeness carefully, on the ground that *Warhol* narrowed the scope of transformative use and lower courts are still applying it.

**DMCA safe harbor.** This question arises when the accused is a service provider hosting user content. Claude is told to flag whether 17 U.S.C. § 512(c) applies, checking for:

- a designated agent;
- a notice-and-takedown procedure;
- no actual or red-flag knowledge;
- no financial benefit attributable to infringement the provider could control;
- expeditious takedown on valid notice;
- a repeat-infringer policy, which is required.

**Limit.** The safe harbor does not reach direct infringement by the service provider itself.